**Pairing session transcript: first day on a beta agent loop in C#**

*Mira and Tom are working on an agent that calls `client.Beta.Messages.Create` with the Anthropic C# package, version 13.1.0.*

**Tom:** I typed the request class with `Beta` in front and it doesn't resolve.

**Mira:** Drop the prefix. In `Anthropic.Models.Beta.Messages` the request classes are plain `MessageCreateParams` and `MessageCountTokensParams`. The prefix goes on messages and blocks: `BetaUserMessageParam`, `BetaMessage`, `BetaToolUseBlock`, and every block param type.

**Tom:** Claude asked for our `reserve_seats` tool. How do I get at the arguments?

**Mira:** `BetaToolUseBlock.Input` is an `IReadOnlyDictionary<string, JsonElement>`. Index it by argument name, then call the `JsonElement` extractor for the type you expect.

```csharp
if (block.TryPickToolUse(out BetaToolUseBlock? tu))
{
    int seats = tu.Input["seats"].GetInt32();
    string flight = tu.Input["flight"].GetString()!;
}
```

**Tom:** Next I put the reply into the history, so `Content = resp.Content`. The compiler rejects that too.

**Mira:** Those are response blocks, `BetaContentBlock`, and a request wants `BetaContentBlockParam`. One isn't assignable to the other.

**Tom:** Is there a `.ToParam()`?

**Mira:** C# doesn't have one. Each block exposes its `Json`, and the param type has a constructor for it. Add `using System.Linq;` and append the full reply as a single assistant turn:

```csharp
messages.Add(new BetaAssistantMessageParam { Content = resp.Content.Select(b => new BetaContentBlockParam(b.Json)).ToList() });
```

**Tom:** Every block, without filtering?

**Mira:** All of them. Wrapping each block's JSON is what carries the thinking blocks and any compaction block through to the next request unchanged.